A logistics company tries three prompts for a Claude API feature that turns dispatcher notes into delivery schedules. All three score roughly 0% on the test set, and the product manager is ready to declare the task too hard.

That conclusion is premature. According to Anthropic's eval health checklist, when everything scores about 0%, the cause is more often a bug in the cases or in the grader than a truly impossible task. The grader is the code or judge that decides pass or fail.

A direct spot-check is to take the reference solution, the gold answer shipped with a case, and run it through the grader. Each case should have at least one gold answer that passes. If the known-correct schedule fails, the eval is broken, and the zeros say nothing about the three prompts. The team should repair the case or grader before judging the feature.